While filling in a federation rule in the Claude Console's Workload identity wizard or through the Admin API, a developer usually knows the Google service account by its email address but still needs its numeric unique ID for `claims.sub`. Anthropic's Workload Identity Federation (WIF) rule should hold the complete number, something like `104892101234567890123`, never just its leading portion. Starting from the email address, the ID comes from the gcloud CLI's `describe` subcommand with the `uniqueId` format:

```bash
gcloud iam service-accounts describe inference-worker@my-project.iam.gserviceaccount.com --format='value(uniqueId)'
```